`PaginationSchema` is a Zod schema in `shared/src/schemas/common.ts`, as specified by the build plan for Canopy, the JIRA-like app in Anthropic's archived `riv2025-long-horizon-coding-agent-demo` repository. It has four fields. `page` is an integer of at least 1 that defaults to 1, `limit` is an integer from 1 to 100 that defaults to 50, `sortBy` is an optional string, and `sortOrder` is 'asc' or 'desc' with 'desc' as the default.

```typescript
export const PaginationSchema = z.object({
  page: z.number().int().min(1).default(1),
  limit: z.number().int().min(1).max(100).default(50),
  sortBy: z.string().optional(),
  sortOrder: z.enum(['asc', 'desc']).default('desc'),
});
```